# How to let Claude Code send push notifications to your phone

Claude Code can let Claude decide when something deserves a push notification on your phone, such as the end of a long task. The setting that grants this permission is `agentPushNotifEnabled`.

**1. Complete the mobile push notification setup.** The key only allows notifications. Nothing arrives on your phone until you have also followed the setup steps for mobile push notifications.

**2. Turn the setting on.** Add the Boolean to any Claude Code settings file: user (`~/.claude/settings.json`), project (`.claude/settings.json`), local (`.claude/settings.local.json`), or the managed settings that your organization deploys.

```json
{
  "agentPushNotifEnabled": true
}
```

You can also run `/config` and switch on **Push when Claude decides**. That row shows up only when feature-flag fetching is on. If an older version of Claude Code left a value in `~/.claude.json`, Claude Code still reads it. With the key unset, Claude Code falls back to the value saved to your account, and to `false` when the account has none.

**3. Keep Remote Control connected.** In a local session, Claude can send a notification while Remote Control is connected.

**4. Set the account value if you use a server.** Sessions that run under a `claude remote-control` server do not follow the key. They follow the value saved to your account. To change it, open a Claude Code session in your terminal, run `/config`, and turn **Push when Claude decides** on or off. When the toggle already shows what you want, flip it and flip it back, which makes Claude Code save that value to your account.